Keeping Claude's reasoning separate from its final answer takes one loop in PHP. Reading `->text` straight from the first content block throws when thinking comes first, and with extended thinking the thinking blocks precede the text block. Each block is therefore checked before it is read. The Anthropic PHP SDK class that holds the reasoning is `Anthropic\Messages\ThinkingBlock`, while the answer arrives in a `TextBlock`.

```php
use Anthropic\Messages\ThinkingBlock;

$reasoning = '';
$answer = '';
foreach ($message->content as $block) {
    if ($block instanceof ThinkingBlock) {
        $reasoning .= $block->thinking;
    } elseif ($block->type === 'text') {
        $answer .= $block->text;
    }
}
```